`client.files` is the namespace that the Anthropic TypeScript SDK uses for managing files in the Claude Files API. Its list, retrieve-metadata, delete and download calls need no beta header, since the Files API has left beta. The condition is the SDK version, which must be 0.119.0 or later. Older code that sends `files-api-2025-04-14` can be moved off that header.

```typescript
import Anthropic from "@anthropic-ai/sdk";

const client = new Anthropic();
const meta = await client.files.retrieveMetadata("file_011CNha8iCJcU1wXNR6q4V8w");
```